**Doesn't the CFO own every metric on the KPI dashboard in Anthropic's value-creation-plan skill?**

No, ownership is spread across four executives. The KPI (key performance indicator) dashboard template in the `value-creation-plan` skill, from the anthropics/financial-services repository, gives each metric a current value, a Year 1 target, an owner and a reporting frequency. The CFO owns three of the seven KPIs: EBITDA, EBITDA margin and cash conversion. Revenue belongs to the CEO. The CRO (chief revenue officer) owns new customer wins and net retention, while the CHRO (chief human resources officer) owns employee turnover. Every KPI is reported monthly except new customer wins, which is reported weekly.